`base44-sandbox` is a skill in the Base44 plugin for Claude. Its purpose is developing a Base44 app remotely inside Base44's cloud sandbox, with the developer using their own agent. The plugin's marketplace listing spells out what this mode leaves out: "no local checkout and no deploy/push commands". The listing also describes the implementation as remote.